A robotics lab has a Python agent that runs simulation scripts. Some runs belong in the lab's AWS account, and others belong on a workstation under a researcher's desk. The developer searches the SDK for a call that creates a place to run tools and finds none.

Claude Managed Agents, in beta on Amazon Bedrock, has no environments API. The choice is made per session: `environment_id` takes the Amazon Resource Name (ARN) of the sandbox where the session's tools run. For the AWS account, pass the ARN of an AgentCore Runtime or one of its endpoints. For the workstation, pass the Amazon Bedrock project's self-hosted environment ARN.

```json
{"environment_id": "<ARN of the sandbox>"}
```

The field is `environmentId` in Java, `environmentID` in PHP, and `EnvironmentID` in C# and Go.